For information about a company's industry and competitors, an analyst can turn to research reports (Gartner, Forrester, IDC, etc.), market research reports, news articles and trade publications, the websites and SEC filings of competitors, and key executives' LinkedIn profiles. Anthropic's initiating-coverage skill groups these as the secondary sources for its Task 1, Company Research. The skill sits in the equity-research vertical plugin of the GitHub repository anthropics/financial-services.